Flipping through generated slides by eye has left Omar, a QA tester, with opinions but no score. He is working through Anthropic's Eval-Driven Agent Development workshop, where a Claude Managed Agent produces slide decks, and he wants a grade that he can obtain again with the same command.

The workshop grades decks with a combination of two methods: programmatic checks, which are tests performed by code, and an LLM judge, which is a language model that assesses the output. Both are part of the `eval` script:

```bash
npm run eval -- technology
npm run eval -- --all
```

Omar uses the first form to grade the single task named `technology`, and the second to grade all tasks. Grading comes after the agent has generated the decks. The graders themselves are defined in `src/graders.ts`, which serves as the eval rubric.